Deep into a long chat, a property-management assistant returns no answer for the tenant, and the next request, chained to that response, gets a 404.

The chat is a message thread (append-only, stored by the API) using threshold compaction, both under beta headers: `message-threads-2026-08-12` and `compact-2026-01-12`. At the trigger, the API writes a summary and halts. The response holds a `compaction` block, perhaps with others such as server tool blocks, and `stop_reason` is `"compaction"`. Neither that response nor the request's messages are stored, which explains the 404 when continuing from its `id`.

Scan each response for the block, then read `content`. Text can seed a new thread. `null` means no summary exists, so don't start from it; `stop_reason` may then be `"refusal"` if safeguards blocked the summary. This applies on the Claude API, Claude Platform on AWS, and Claude in Microsoft Foundry.